**Q: After attaching our own key to Claude, where can I see Anthropic using that key, and what does that log actually prove?**

Look in your cloud provider's key management service (KMS) audit log. For an organization with customer-managed encryption keys (CMEK), Anthropic's use of the key is recorded in CloudTrail, Cloud Audit Logs, or Azure Monitor, depending on where the key lives.

That log gives you independent confirmation of key usage patterns. It is not a per-read record of human access, so don't treat it as a list of the times Anthropic personnel viewed content. That list comes from Access Transparency, which writes an `anthropic_access` event to the Compliance API Activity Feed for each human view of covered content.